The fingerprint commands for a Claude Enterprise MCP tunnel (one each for Helm, Docker Compose, and your own server certificate) print the SHA-256 fingerprint of an install's certificate authority (CA). They are meant for release 3.0.0 or later. An install on an earlier release doesn't use them: ask your Anthropic account team for the CA fingerprint. Revoke no certificate while you wait for it, since a revoked CA makes requests fail immediately on any install still using it.